A travel-planning assistant uses server tools on the Claude API and resends every refused request to another model. Its cost estimate assumes that each resend gets a discount and that tool work is paid for once. The code reads a token from each refusal without checking whether one is there.

The token comes from fallback credit, a beta Messages API feature (`fallback-credit-2026-07-01` on both requests) that lowers the cost of a retry on another model. Not every refusal includes one. When the retry goes out with no token, server tools can run a second time and be billed a second time.

So check `stop_details.fallback_credit_token` before retrying and decide whether a tokenless retry is worth that cost. In the Python SDK, `fallback_credit_token=token or anthropic.omit` leaves the parameter out when the token is missing, and the request is still sent.